Planning a sprint, the lead of a bookstore recommendation service asks how much Claude access configuration must be redone now that Microsoft Entra turns out to issue v1.0 tokens for their reused app registration. A colleague suggests looking up every identifier again.

Most of the Workload Identity Federation setup stays as it is. The `oid`, `sub` and `tid` claims hold identical values in v1.0 and v2.0 tokens, so federation rule matches on them need no edits. Four items differ:

| Item | v1.0 | v2.0 |
|---|---|---|
| Issuer URL (`iss`) | `https://sts.windows.net/<TENANT_ID>/` | `https://login.microsoftonline.com/<TENANT_ID>/v2.0` |
| **Token issuer** in the Claude Console's **Connect workload** wizard | **v1 (sts.windows.net)** | **v2.0 (login.microsoftonline.com)** |
| Audience (`aud`) | Identifier URI passed as `resource`, such as `api://<APP_ID>` | Audience app registration's client ID |
| Caller's client ID claim | `appid` | `azp` |

Copy the issuer URL and audience exactly from a decoded token.